**My MCP tool takes ages to finish. Can Claude kick it off and come back for the answer later?**

Yes, provided the connector supports tasks. With such a connector, an MCP tool call can start a long-running task in the background, and Claude picks up the result when the task is ready. This works in two places: new chats in the unified Claude experience, and Claude Code on the web. Both conditions matter, so the connector has to support tasks and the call has to happen in one of those surfaces. For now, background tasks don't work in some places, including project threads, incognito chats, and Claude Code's cloud scheduled tasks.